**Prompt cache and prefix check effects of converting async calls**

The prompt cache is affected when you turn async tool calls into ordinary calls, each with one final result, in the Claude Messages API. Editing `messages` invalidates the cache from the first edited message on. Removing the wait tool from `tools` invalidates it from the start. When responses in the conversation have thinking blocks, the same edits can also fail the prefix check.